**Our main branch requires one approving review, so a developer who asks Claude Tag for a change still needs someone else to sign off, right?**

Not with that setting. Claude Tag is the author of any pull request it opens, whether the request came from a channel or a DM. GitHub's rule that you can't approve your own pull request therefore binds Claude, not the developer who asked for the change. With only one approving review required, that developer can approve the pull request and merge it with nobody else involved.

If you want a second person to see Claude's work before it merges, require that second review in GitHub. You can require two approving reviews, or require a status check that only Claude's pull requests must pass.